Step 1 of the Debugging Guide in the archived repository anthropics/riv2025-long-horizon-coding-agent-demo is called "Stop and Analyze". It has the demo's coding agent use the Think tool to state four things about an issue before acting: what should happen, what is happening, possible root causes, and investigation steps. The guide gives this template:

```
[Think]: "I'm encountering [specific issue]. Let me analyze:
- Expected behavior: [what should happen]
- Actual behavior: [what is happening]
- Hypothesis: [possible root causes]
- Debug strategy: [investigation steps]"
```